Halfway through reviewing a draft letter, an attorney at a medical-device distributor learns that the customer who owes money is based in another state than she thought and that the contract raises a question about which law governs. Can she still send it? The `demand-draft` skill in the litigation-legal plugin of Anthropic's claude-for-legal repository says to confirm first. Its draft assumes the jurisdiction identified in the intake, along with the forum's applicable settlement-communication rule, which is FRE 408 in federal and the state equivalent otherwise. The skill cautions that legal rules, deadlines, fee-shifting and statutory hooks vary materially by jurisdiction. If the facts touch a different forum, a different counterparty home state, or a choice-of-law question, the draft may not apply as written. Her matter touches two of those three, so it needs confirming before sending.